**Cost exercise: what caching tool definitions buys on the Claude API**

*Setup.* A travel-booking service sends the same large list of tool definitions with thousands of Claude API requests. The list does not change between requests. For round numbers, suppose the definitions total 8,000 tokens.

*Step 1: check the fit.* Prompt caching stores a stable prefix of a request so later requests can reuse it. It is the right tool when a tool list is large but fixed, as this one is. The definitions are cached once, and the cached prefix then serves thousands of requests.

*Step 2: price the write.* Writing to the cache carries a 25 percent markup over base input pricing. The 8,000 tokens are therefore billed at 1.25 times the base rate on the write, which equals the base price of 10,000 tokens.

*Step 3: find the payback.* That markup pays back on the second request that hits the cache. The size of the saving afterward depends on the cache read price, which differs by model, so compute it for the model in use.

*Step 4: count the context.* The definitions still occupy 8,000 tokens of the context window on every request. Prompt caching lowers what later requests pay for repeated tokens, and it leaves the number of tokens in context unchanged.

*Step 5: place it in the plan.* For a high-volume agent, a reasonable sequence begins with caching tool definitions from the start. Tool search, which loads definitions on demand, comes in at 10 or more tools or when baseline context usage becomes noticeable. Context editing, which removes old `tool_result` blocks, follows once conversations run long enough for early results to lose relevance. Programmatic tool calling, which runs several calls as one script, is worth considering for repetitive chains of small calls that could be batched.